**`bypassPermissions` mode and `always_ask` tools (TypeScript Agent SDK)**

In `bypassPermissions` mode, the handling of an in-process MCP tool marked `always_ask` depends on the `CLAUDE_CODE_REMOTE` environment variable. When it is `true`, as it is in a cloud session, the call is approved without the `canUseTool` callback, whatever the tool's annotations say. Anywhere else, the call reaches the callback. To have it reach the callback in a cloud session too, run the session in `default` or `acceptEdits` mode. The policy requires Agent SDK v0.3.301 and Claude Code v2.1.301 or later.